Ten minutes before a leadership meeting, an IT manager at a publishing house is asked which people are spending the most on Claude. There is no time to export data and build a spreadsheet.

Analytics chat in Claude Enterprise lets admins ask about their organization's usage in plain language, without pulling a full report. Anthropic's August 2026 cost guide gives two sample questions: "Who are our top spenders this month?" and "Which team's usage grew fastest this quarter?" The manager can ask the first one as written.

Analytics chat is one of three features the guide lists for understanding Claude usage. The others are usage analytics, which break spend down by person, team, and model, and the Analytics API, which makes the same data available to a team's existing systems.